After you click **Create key** in the Claude Console, the dialog may present alternative ways to connect before it lets you configure a Developer API key for the Claude API. You still need to name the key and pick values for **Expires**, **Linked account** and **Scope**. To get to those fields when the other connection options appear first, click **Somewhere else**.